If you would rather not have `state`, `nonce` and the code challenge appear in the authorization URL that a user's browser follows, let your server deliver them first. The server authenticates to `auth.claude.com` with its client assertion and gets back a short-lived `request_uri`, which the browser carries along with the client ID and nothing else. Sign in with Claude (beta) calls this a pushed authorization request. A desktop or mobile app with a confidential client that starts the sign-in itself doesn't hold the assertion, so it puts the values in the URL instead.